**`clear_at` reminders are never deleted by the loop**

A system message with `clear_at: "next_user_message"` (a turn-scoped message, beta `mid-conversation-system-clear-at-2026-08-21` on the Claude API) gives an instruction that lasts until the next user message, yet the entry itself stays in the `messages` array. Anthropic's loop for reminding a quiet Claude agent removes none of them. Leaving each reminder in place has two benefits: the prompt cache keeps matching, and `thinking` blocks that come later in the conversation stay valid.